A corporate counsel at a consumer goods company spends much of her week marking up contracts and checking advertising copy before it goes out. Skeptical of vendor claims, she asks whether the company that makes an AI model has its own lawyers use it for chores like hers.

In Anthropic's case, the company says that they do. Anthropic's deployment guide for the legal industry describes how Anthropic's own legal team uses Claude to accelerate its most tedious processes. The two examples Anthropic named are contract redlining and marketing content reviews, which match the counsel's two recurring tasks. This account is Anthropic's description of its internal practice. She can find it in the guide, which Anthropic introduced and linked in its May 15, 2026 article "Deploying Claude across the legal industry."